`meetingEmbed`, `meetingCustomUi` and `customVideo` are three boolean signals in the example `zoom-general` router of the partner-built Zoom plugin (anthropics/knowledge-work-plugins). They tell meeting intents apart from video intents by keyword. `meetingCustomUi` fires on phrases such as "custom meeting ui", "zoommtgembedded", "zoomapproot" or "component view". The other two use the lists below, where `hasAny` tests the lowercased query `q` for substrings. Because "component view" sits in both meeting lists, that phrase sets `meetingEmbed` and `meetingCustomUi` together.

```ts
meetingEmbed: hasAny(q, ['meeting sdk', 'embed meeting', 'join meeting ui', 'client view', 'component view']),
customVideo: hasAny(q, ['video sdk', 'custom video', 'attachvideo', 'peer-video-state-change']),
```